`GET /v1/organizations/rate_limits` is the Claude Admin API endpoint that reports rate limits at the level of the whole Anthropic organization. The Python SDK exposes it as a `list` method that accepts `model` and `group_type` arguments, with `...` standing for your values here:

```python
client.beta.organization.rate_limits.list(model=..., group_type=...)
```

The `ant` CLI form uses a hyphen: `ant beta:organization:rate-limits list`.